**Q: To show each row's share of total revenue, don't I have to compute the total in a separate subquery and join it back?**

You don't. The `sql-queries` skill in Anthropic's data plugin computes percent of total with a window sum in the same expression. An empty `OVER ()` gives the overall total, so dividing `revenue` by it yields each row's share of everything, aliased `pct_of_total`. Adding `PARTITION BY category` makes the denominator the category's total, which yields the share within that category, aliased `pct_of_category`.

```sql
revenue / SUM(revenue) OVER () as pct_of_total
revenue / SUM(revenue) OVER (PARTITION BY category) as pct_of_category
```